A finance director sees the monthly AI bill jump and nobody can tell her why. She asks how other companies find the cause quickly. EvenUp, which runs Claude models in its platform for personal injury law firms, tracks the cost of every task. According to Anthropic's case study, that lets it trace a spike to its source within a day. Emre Yamangil, EvenUp's Principal Machine Learning Engineer, explained why the company watches spending this closely. "Getting one case right is easy," he said. "Getting the hundred-thousandth case right at a cost a firm can actually afford is the hard part." He added: "Cost is something you engineer." For the finance director, the practice to borrow is recording spend task by task.